On Amazon Bedrock, zero data retention (ZDR) applies to a whole AWS account, and that account may carry requests for many eligible end customers. Moving their traffic into it involves more than choosing the right account, because each request also has to indicate whose it is. The value that does so sits in the request body, and it is the end customer's user profile ID.